**How much time is there to recover Sealed Safety Data after a bucket failure?**

*Our customer-owned S3 bucket for Enterprise Frontier Safeguards broke on Friday evening and we're debating whether it can wait until next week. Is there a deadline?*

There is one, so don't wait. With Enterprise Frontier Safeguards (EFS, in beta) on Claude Platform, Anthropic deletes whatever Sealed Safety Data it hasn't recovered about 72 hours after that data was sent. The clock starts at sending time, so data from Friday evening reaches the limit around Monday evening. Within that window you need to restore the bucket and Anthropic needs to run its recovery.

On Claude Platform on AWS, the time can be shorter than 72 hours. Tell your Anthropic account team as soon as you notice the failure.